A travel booking app lets an agent reserve hotel rooms once the traveler agrees. The developer's first version books the room the instant the traveler taps Approve, before the platform has registered that decision.

For a Claude Managed Agents session with async tools (the agent keeps working while calls are open), the trigger should be the server's echo of the confirmation. When a custom tool call, meaning one his own code executes, arrives with `evaluated_permission` `"ask"`, the Python client stores it under its event ID: `asked[event.id] = event`. It starts the tool only when a `user.tool_confirmation` event comes back with a matching `tool_use_id`, a `result` of `"allow"`, and no result yet recorded for the call.

```python
if event.type == "user.tool_confirmation":
    call = asked.pop(event.tool_use_id, None)
    if call and event.result == "allow" and call.id not in closed:
        threading.Thread(target=run, args=(call,)).start()
```

`closed` is the set of call IDs that already have results, and `run` books the room.